To name the domains a container can reach in a cloud environment with `limited` networking, a user of the Anthropic Terraform provider lists them as strings in `config.cloud.networking.limited.allowed_hosts` on the `anthropic_beta_environment` resource, for example:

```terraform
allowed_hosts = ["api.example.com"]
```

Deleting this line from the Terraform configuration later does not clear the domains. The environment goes on using the list it already had.